A Lambda function that asks AWS STS for a token to exchange with the Claude API, and gets `OutboundWebIdentityFederationDisabledException` from `GetWebIdentityToken`, has hit an account-level switch that is off by default. The fix is in the AWS console: open **IAM**, select **Account settings**, and enable **Outbound web identity federation**. Workload Identity Federation (WIF) through STS depends on that flag being on.